To give attendees of the Claude Agent SDK workshop (anthropics/agent-sdk-workshop, Python) a new group of tools to pick from, called a tool category, a maintainer makes three changes. The tools are written first, as `@tool`-decorated async functions. Next they are gathered into one server:

```python
my_server = create_sdk_mcp_server(name="...", tools=[...])
```

The last change is an addition to the `TOOL_CATALOG` dict. All three happen in a single file shared by the breakout exercises, with the dict sitting at its bottom: `02-breakouts/_shared/tool_library.py`.